**We use `bedrock-runtime` today and want to try `bedrock-mantle` from Rust. Is there a separate Cargo feature to enable for that?**

There isn't. In the Anthropic Rust SDK (in beta), the one `bedrock` Cargo feature covers both Amazon Bedrock endpoints, and only the module you import from `anthropic::platforms` differs. Use the `bedrock` module for `bedrock-runtime` and the `bedrock_mantle` module, spelled with an underscore, for `bedrock-mantle`. If you already ran this, you have both:

```bash
cargo add anthropic --features bedrock
```

Claude Platform on AWS is a different platform with its own setup: it needs the `aws` feature and the `aws` module.